**My coworkers are split. Half of them believe whatever the AI says, and the other half refuse to rely on it at all. Which camp has it right?**

Both camps are treating trust as a switch that is either on or off, and the Claude Academy tutorial "Can you trust what AI tells you?" rejects that picture. In its words, trust in AI is "a dial you turn, not a switch you flip." A dial has positions between the two ends, which means your coworkers don't have to choose between accepting everything and accepting nothing. The 5-minute video goes on to show how a person can set their own level of scrutiny for the answers an AI gives.